A travel-planning app's agent keeps fanning work out to many parallel helpers, and the developer tries to stop it by setting the option to null. New sessions can still start those runs. The feature is dynamic workflows in Claude Managed Agents (beta), set by the `workflows` member of the `multiagent_20261001` block. Sending `workflows: null` puts the member back to its default, and the default for `workflows` is enabled. Turning it off takes an explicit type in an `agents.update()`:

```json
{"multiagent": {"type": "multiagent_20261001",
                "workflows": {"type": "disabled"}}}
```

The setting then stays off until an update turns it on again. Sessions copy the setting when they are created, so the developer should confirm the change in a session created after the update.